Failure and recovery of an external key gained webhook events in the Anthropic TypeScript SDK on 2026-11-17, with version 1.10.0. An update to a user profile's program status has its own event, `user_profile.program_status_updated`, which arrived on 2026-11-09 in version 1.7.0 and was accepted on organization webhook endpoints from that release. Those endpoints, and the enforcement events for user profiles, go back to version 0.137.0 of 2026-10-20.